A contributor changes the type of one attribute in the Anthropic Terraform provider. Freshly created resources work in his tests, and he asks what happens to resources that people created earlier.

REVIEW.md in the anthropics/terraform-provider-anthropic repository explains the risk. Terraform keeps every value the old provider returned in the state file, and on the next plan hands it to the new provider, decoded against the new schema. Three mistakes follow from that:

- An attribute retyped or reshaped without a schema `Version` bump and a `StateUpgrader` can fail the decode for every existing resource, or decode into something else.
- A `Version` raised without an upgrader from every earlier version fails the decode outright.
- An upgrader that drops or reinterprets a value corrupts state quietly.

His change therefore needs the `Version` bump together with a `StateUpgrader`, with every earlier version covered and values preserved.